**Q: A teammate says we should move off Claude Sonnet 5 because the $2 / $10 rate was only a launch promotion. Was it?**

A: It started as introductory pricing, but your teammate's information is out of date. On August 10, 2026, the introductory rate of $2 / $10 USD per MTok (million tokens) became the standard price for Claude Sonnet 5. An increase to $3 / $15 USD per MTok had been scheduled for September 1, 2026, and the same announcement cancelled it. If the case for migrating rested on that September price rise, the reason no longer applies.